Gig dates on a live-music listings site carry a "confirmed" badge set by agents. Fans complain that some confirmed shows were only rumours on a forum.

The developer's system prompt isn't the only text involved. The checking happens in a dynamic workflow run on Claude Managed Agents (beta), and the workflow writes the prompts for its own agents. A review should therefore look at how those prompts define words like "confirmed" or "passed". Does "confirmed" require the venue's own calendar, or any mention at all?

Part of this costs nothing to read: each thread's first input (`agent.thread_message_received` on that thread's stream) and, for an agent the workflow defined, the `system` on the thread's `agent`. Seeing the whole workflow means asking the agent to print it after the work is done, a paid turn that returns the agent's copy rather than a record.